**Guided setup for Claude Code on Amazon Bedrock**

Getting Claude Code running on Amazon Bedrock involves authenticating with AWS, configuring a region, verifying credentials and pinning models. As of release 2.1.92, a user can be walked through each of these steps interactively. The entry point is the "3rd-party platform" choice on the login screen, which leads to the Bedrock setup wizard introduced in that version.